**Q: What do I need in place before a customer's Claude organization can pick up the bill for requests from my app?**

The feature is Linked billing, which launched in beta on November 17, 2026. It let your customers pay for the Claude usage in your app through their own Claude organization. It involved four pieces:

1. **An eligible customer:** their organization pays Anthropic directly for API usage.
2. **A link:** the customer links their organization to your app.
3. **The beta header:** you use `user-profiles-billing-2026-10-01`.
4. **A payer choice:** once the link exists, you set `billing_policy` on each `/v1/messages` or `/v1/chat/completions` request to choose who pays.

Because `billing_policy` is set per request, the choice of payer is made call by call.